The `agent.spawn` hook on `fork: true` in Claude Code's agents-md mod runs under `claude-md-or-agents-md` and `claude-md-and-agents-md`. A fork started by the Agent tool shares its parent's prompt prefix, so the hook copies the parent loop's delivered nested files (subdirectory `AGENTS.md` files already attached) to the fork's loop, and they are not attached again. A run that resumes a fork is passed on untouched and keeps its own set. A fork no tool call starts (`/fork`, `/subtask`, `/btw`'s fork key, with an empty `tool_use_id`) starts from an empty set, since it may hold an older transcript than its parent's.